**I'd like Claude Tag's signed JWT to last a full day so it isn't so short-lived. Can I set 86,400 seconds? And how long can the claims be?**

A day is too long. For an `oauth2_jwt_bearer` Bundle credential in the Claude Tag API (beta, Claude Enterprise organizations only), Claude Tag signs a JSON Web Token (JWT) and exchanges it for an access token. The integer `jwt_lifetime_seconds` sets how long that JWT is valid and must be from 1 to 3,600, so one hour is the most. It defaults to 300.

As for lengths, `token_endpoint`, `issuer`, `audience`, `subject` and `scope` can each hold up to 4,096 bytes. Sending 86,400, or a longer string, returns `400` with no error code.